Anneke maintains a Model Context Protocol (MCP) server for weather data and has published several releases. The very first one, 1.0.0, is outdated and she no longer supports it, but the later releases must stay visible.

In the MCP Registry, which is in preview, she can delete that single version. She runs `mcp-publisher status`, sets the status to `deleted`, and passes both the server name and the version as arguments:

```bash
mcp-publisher status --status deleted --message "No longer maintained" \
  io.github.my-username/my-server 1.0.0
```

The trailing `1.0.0` is what points the command at one release; she replaces `io.github.my-username/my-server` with her own server's name. Version 1.0.0 is then hidden from default API listings. Its metadata is not permanently removed, and setting the status back to `active` restores it.